Which headers can you leave to the tooling when you set up customer-owned storage in the Enterprise Frontier Safeguards beta? The `ant` CLI and Anthropic SDKs such as Python and TypeScript add your credential and `anthropic-version` without help. They add `anthropic-beta: efs-2026-10-01` on External Storage requests, which act on Anthropic's record of your bucket. They skip it on workspace requests that set `inference_data_privacy`, including attach and detach. There you supply `efs-2026-10-01` to the SDK, or to the CLI's `--beta` option.